**sandbox-runtime proxy: no TLS inspection by default**

The built-in proxy in sandbox-runtime, Anthropic's OS-level isolation tool for Claude Code and Agent SDK agents, checks its domain allowlist against the hostname that the client supplies. By default it neither terminates nor inspects encrypted traffic. Code running in the sandbox can therefore potentially reach hosts outside the allowlist through domain fronting or similar techniques. A threat model that requires stronger guarantees calls for a TLS-terminating proxy that inspects traffic.